**Q: My understanding is that Nutrient PDF Editor can only add annotations, with no way to change or remove them. True?**

That is mistaken. The Nutrient PDF Editor plugin, listed in the Claude marketplace for working on PDFs directly from Claude, has five annotation tools among its 16:

- `create_annotation`
- `read_annotations`
- `update_annotation`
- `delete_annotation`
- `apply_annotations`

Adding an annotation is the job of `create_annotation`, but the set goes further. Annotations can be read with `read_annotations`, changed with `update_annotation` and removed with `delete_annotation`. A fifth tool, `apply_annotations`, applies them. Note the spelling: the create, update and delete tools use the singular "annotation", while the read and apply tools use the plural.